`usage.iterations` in a Claude API response reports some tokens that the top-level `usage` totals leave out. This happens when compaction or the advisor tool is enabled; the advisor tool is a beta feature that lets the executor model consult an advisor model. For such requests, sum cost over `usage.iterations` instead of the top-level counts. Entries of the `advisor_message` kind are priced at the advisor model's rates.